The transparency log technique produces a tamper-evident record, and it underlies Anthropic's beta log of Access Transparency events as well as Certificate Transparency and the Go module checksum database. The operator only appends entries. On each growth of the log, the operator signs a checkpoint, a short statement committing to all entries so far through a Merkle tree hash. A holder of that checkpoint can later demand proof that everything it covered is still present, unchanged and in order. The guarantee of noticing a removed or rewritten entry applies to a verifier who kept a checkpoint covering that entry.